**Q: Two small things in the Claude Agent SDK for TypeScript. Can I control debug logging from code? And can the agent read only some pages of a long PDF?**

Both capabilities arrived in version 0.2.30 of the Claude Agent SDK for TypeScript. For logging, that release added the `debug` and `debugFile` options, which give programmatic control of debug logging.

For PDFs, it added an optional `pages` field to `FileReadToolInput`, the file-reading tool's input type, for reading specific PDF page ranges. A matching `parts` output type was added to `FileReadToolOutput` for page-extracted PDF results, so code that processes file-read output should be ready to handle `parts`.